A `PreToolUse` hook in the Python Agent SDK runs for tool calls that the `can_use_tool` permission callback does not see. The callback is skipped when an `allowed_tools` entry or a settings allow rule approves a call, or when the permission mode approves it, as `acceptEdits` mode does for a file edit. Because the hook runs for those calls too, it is the place to check them.